A subagent spawned by another subagent never offers **Run in background** in the Claude Code extension for VS Code, because that action is limited to subagents started by the main agent. You can still cut such a nested subagent short, and any subagent waiting on it resumes afterward. Open the agent map, which shows how agents branch, select the nested subagent's row, and press **Stop agent** on its card.